`"response_inclusion": "excluded"` on the Claude API web search tool (`web_search_20260318` or later) changes what the response contains but leaves token usage as it was. The option drops search blocks that a completed code execution call in the same response consumed. Claude reads the output of that code, not the blocks themselves, so removing them has no effect on the token count.

```json
{"type": "web_search_20260318", "name": "web_search", "response_inclusion": "excluded"}
```